A telemetry destination tells the Claude API an observability platform's OTLP endpoint and how to authenticate with it. It receives OpenTelemetry spans for a request or a Managed Agents session when two conditions hold: the destination is enabled, and it covers the workspace where that request or session runs. The API sends the spans to every destination that meets both conditions, so more than one destination can receive them.